Almost every Claude call in a wedding-seating planner goes out directly, but one diagnostic call has to pass through a proxy so that the developer can watch it. His stopgap is a second, nearly identical `Anthropic(...)` constructor that he keeps in step with the first by hand.

The Anthropic Python SDK allows the HTTP client to be customized per request, which makes the duplicate constructor unnecessary. The method is `with_options()`, and it accepts an `http_client` just as the constructor does:

```python
client.with_options(http_client=DefaultHttpxClient(...))
```

`DefaultHttpxClient` is imported from `anthropic`, and settings such as `proxy="http://my.test.proxy.example.com"` go in its parentheses. It is the class to use instead of a raw `httpx2.Client`, since it retains the SDK's defaults, such as timeouts and connection limits. The `http_client` value must be an `httpx2` client; one from the separate `httpx` package raises a `TypeError`.